A weight of 40-60% is typical for discounted cash flow analysis in a blended price target, and reliable forecasts justify the upper part of that range. Market sentiment enters through trading comparables, typically at 25-40%. Precedent transactions usually carry 10-25% and stay lower unless a merger or acquisition is likely. These ranges appear under the weighting rationale in Step 5 (Valuation Reconciliation) of Task 3 of the initiating-coverage skill, from the equity-research plugin in anthropics/financial-services.